A user of the S&P Global funding-digest skill may name only a sector, such as cybersecurity, and no particular companies. The skill then needs an initial set of names from which to build the company universe. Those starter names, called seeds, come from per-sector lists kept in the "Sector Seed Companies Reference". That document is the file `sector-seeds.md`, part of the partner-built S&P Global plugin in the anthropics/financial-services repository on GitHub.